**Avoiding lost or hijacked resources during an HTTPS move**

Callers can lose access to their own resources, or take over someone else's, if their recorded identity shifts while you move an identity provider to HTTPS. That move is required when self-hosted Claude Managed Agents is upgraded from 0.17.0 or earlier with an HTTP issuer. The server ties ownership to two values: the `name` of the issuer entry and the caller ID picked by `subject_claim`, called the subject. Both must stay the same, along with the provider itself. Don't continue the move unless each caller's subject matches at the new address.